**Q: Our Zoom Contact Center iOS code still uses `onService:error:detail:`. I believe that one is deprecated now. Correct?**

A: Correct. The deprecation note in the iOS reference map of the Zoom plugin for Claude, a partner-built plugin in Anthropic's knowledge-work-plugins repository, marks `onService:error:detail:` as deprecated in the Zoom Contact Center iOS SDK and says to use `onService:error:detail:description:` instead.

```
onService:error:detail:               (deprecated)
onService:error:detail:description:   (use this)
```

The two names are easy to confuse because the replacement begins with the full old name. The difference is the added `description:` part at the end, so check for that suffix when updating the code.